**When our Cowork plugin goes out to the company, does everyone get it automatically, or do they have to go find it?**

Either can happen, depending on a choice made at publish time. The person who owns your organization's private marketplace (the catalog of company-approved plugins that an admin manages) picks one of three options when publishing a Claude Cowork plugin:

- **Available to install:** the plugin appears in the company Directory, and people install it if they want it.
- **Installed by default:** everyone already has it installed, and they can turn it off.
- **Required:** the plugin is installed and stays on.

The marketplace owner makes this selection, so tell them which behavior you have in mind when you hand the plugin over.